A spreadsheet has become the only record of what a bird sanctuary's visitor guide has uploaded for Claude. Whenever the Go service sends a new species sheet, a volunteer copies its ID into a row, and the rows have drifted out of date.

The Files API can be asked directly. Besides `Upload`, the Claude API Go SDK offers four more methods under `client.Files`:

- `client.Files.List` lists files.
- `client.Files.GetMetadata` fetches a file's metadata.
- `client.Files.Download` downloads a file.
- `client.Files.Delete` deletes a file.

For the sanctuary, `List` replaces the hand-kept inventory, `GetMetadata` looks up the details of one sheet, and `Delete` removes a sheet that has been superseded. Since the Files API is out of beta, these calls go out with no beta header, and they need Go SDK version 1.65.0 or later.